An engineering lead at a travel agency has a working chat assistant and has been asked to make it act on its own, remember travelers between conversations, and reach out when something changes. Before estimating the project, he wants a list of the pieces to build around it.

Anthropic's guide "Building always-on agents," published November 13, 2026, names five core primitives in the surrounding architecture of such an agent:

1. An event inbox
2. Timers
3. Memory
4. Permissions
5. An outbox

An always-on agent manages context across sessions and acts without direct supervision, but it runs on the same core loop as other agents. The guide locates the difference in these primitives, which control when the agent wakes up, what carries over between runs, and how its work reaches the user. His estimate can be organized around those five parts.